**Where `ant` sends AWS credentials in Bedrock mode**

In Amazon Bedrock mode, the Claude Platform CLI, `ant`, delivers your AWS credentials to Bedrock and nowhere else. As a result, the general base URL settings have no effect on those requests, and custom headers defined in the environment are left off them too. The settings ignored in this mode are the `--base-url` flag, the `ANTHROPIC_BASE_URL` variable and the `ANTHROPIC_CUSTOM_HEADERS` variable.